**A client of ours wants retained Claude prompts kept in customer-controlled storage. We're the vendor in the middle, calling Claude on Amazon Bedrock. Is there a program for that?**

There is: Enterprise Frontier Safeguards (EFS). With EFS, the prompts and responses that get retained are held in storage the customer controls. Your position as the middleman is covered too. A business that serves Claude to its own customers through Amazon Bedrock can apply to become an EFS platform and extend the feature to those customers, whom the program calls "end customers." Coverage is limited to the models that EFS supports, so confirm that the Claude model you serve is one of them.